Empty content plus an explanatory error is what a Go handler returns to stop a tool call it should not perform. The message here reads "denied by the user:" followed by the address in `input.To`.

```go
if !approved(input.To) {
    return anthropic.BetaToolResultBlockParamContentUnion{},
        fmt.Errorf("denied by the user: %s", input.To)
}
```

These lines come first in the handler so that no work precedes them. They form the approval gate for a tool run by `BetaToolRunner`, the beta tool runner in the Claude API's Go SDK.